Anyone who can write a regular Claude API request in C# already knows most of the beta version, because the Anthropic C# SDK keeps the overall shape: a model, a token maximum and a list of messages. The beta form also names the flag of the feature it enables, in a property called `Betas`, and swaps `UserMessageParam` for the beta user-turn type, `BetaUserMessageParam`.

```csharp
using Anthropic.Models.Beta.Messages;

var parameters = new MessageCreateParams
{
    Model = "claude-opus-5-6",
    MaxTokens = 4096,
    Betas = ["<beta-flag>"],   // replace with the real flag
    Messages = [ new BetaUserMessageParam { Content = "..." } ],
};
```

Pass `parameters` to `client.Beta.Messages.Create`.